The Windsor.ai for Web Analytics plugin for Claude is not limited to Google Analytics 4 and Google Search Console reports. Its marketplace listing names several further subjects that it covers: referral traffic from AI assistants, drops in traffic, Core Web Vitals, and keyword rankings together with backlinks. Users ask Claude about these subjects through Windsor.ai.